Getting an artifact you made in Claude into someone else's hands ends with copying a link and sending it, but a choice comes first: who else is allowed to open it. You make that choice under "Who has access." Team and Enterprise users can also name individual people from their organization, each with their own access level, and only Enterprise plans can add whole groups. All of these controls appear after you open the artifact and click "Share."